# Console and network logs in the browser use tool

The browser use tool is a client toolset for the Claude Messages API. One `browser_toolset_20260801` entry in `tools` gives Claude a set of member tools, and your application runs every call against its own browser automation. Two optional members, `read_console` and `read_network`, expose a tab's logs. Both are disabled by default and are turned on through `configs`:

```json
{
  "type": "browser_toolset_20260801",
  "configs": {
    "read_console": { "enabled": true },
    "read_network": { "enabled": true }
  }
}
```

`read_console` returns the tab's console entries, where each line carries a log, warning, or error. `read_network` returns the tab's network requests, where each line carries the method, URL, status, MIME type, and timing. Both results are text with one line per entry, and both cover only what accumulated since the previous read of that tab.

The purpose of these members is diagnosis. A spinner that never stops may hide a failed request, and a button that does nothing may hide a script error. The logs let Claude find such causes without taking repeated screenshots.

Coverage starts at the moment your browser automation attached to the tab. A tab that was already open may have had traffic before that point, so an empty result is not evidence that the tab was quiet.

The page controls what appears in these entries, and they often hold secrets such as tokens in request URLs. Before your executor (the code that runs Claude's calls) returns a log, it should redact credential-like values that you don't want in Claude's context and truncate very long entries.